**I added `login_scopes` to an issuer on self-hosted Claude Managed Agents and nothing else. Is that enough for terminal login?**

It isn't. `login_scopes` needs `login_client_id`, the client ID of the application that terminal login uses. That field has no default, so you have to supply it, and only one entry in `auth.issuers` can set it. If you accept several OpenID Connect issuers, pick the one that handles terminal login.

```yaml
# inside the one auth.issuers entry used for terminal login
login_client_id: cma-terminal
login_scopes: [openid, profile]
```

The scopes line is optional. Without it, the login requests `[openid]`. Both fields belong in the server's YAML settings file, because `auth.issuers` has no environment variable.